**Mem0 and persistent memory for Claude agents**

Mem0 appears on the Claude marketplace at claude.com/marketplace/plugins/mem0 under the tagline "Persistent memory for AI agents & assistants". The word *persistent* refers to memory that lasts beyond a single session. According to the listing, connecting Mem0 to Claude gives an agent memory that carries across sessions, so that what was saved in one session remains available in a later one.

Three kinds of information are named as things that Claude can store once Mem0 is connected. The first is user preferences, the second is project context, and the third is conversation history. A stored memory is not fixed after it has been written. The listing says that Claude can search its memories, update them or forget them as new information comes in. Storing therefore comes first, and the three later operations (searching, updating and forgetting) act on what has been stored.

Each memory also has a *scope*, meaning the unit that the memory belongs to. In the Mem0 integration for Claude there are three possible scopes: a memory is scoped per user, per agent or per session.

Two lists of three describe the integration, and they are easy to confuse. Preferences, project context and conversation history describe *what* Claude stores through Mem0. User, agent and session describe *how the memories are scoped*.